**A plugin ID that a Claude Tag Bundle rejects**

An attempt to add a plugin to a Bundle can fail with this `400` message from the beta Claude Tag API (Claude Enterprise organizations only):

```text
plugin_ids: names a Plugin that is not available to the organization
```

The rejected IDs are returned in `error.details.plugin_ids`, ready to be checked against the conditions for adding plugins. Immediately after an upload, the remedy is a retry once the plugin's content scan has finished. The code for this case is `plugin_not_available`.